**Q: I want users to tick several plain options in an MCP elicitation, maybe capped at three. What shape did the enum proposal give for that?**

That is `UntitledMultiSelectEnumSchema` in the meta-schema proposed by SEP-1330, the Model Context Protocol (MCP) proposal created on 2025-08-11. It requires `type`, fixed to `"array"`, and `items`, which holds the options. You may add `title`, `description`, `minItems` and `maxItems`. The last two set the minimum and maximum number of items to choose, and both are numbers with a minimum of 0. The definition sets `additionalProperties: false`, so nothing else is permitted.

```json
{
  "type": "array",
  "minItems": 1,
  "maxItems": 3,
  "items": {
    "type": "string",
    "enum": ["Red", "Green", "Blue"]
  }
}
```

The SEP is Final and historical, and the current MCP specification is authoritative.